**Q: We're building a product that we sell to other companies, and each customer's team needs its own space with different permission levels. I've heard that Clerk's Claude plugin goes beyond logins and handles that kind of setup, and even waitlists and billing. Have I got that right?**

That matches what Clerk's listing in the Claude marketplace says. The listing states that the Clerk plugin helps developers build multi-tenant B2B apps, meaning business-to-business apps that serve several customers from one product, using organizations and role-based access. Role-based access ties what a user can do to the role that the user holds. The same listing names two further jobs: configuring waitlists and early access flows, and implementing billing.